A security engineer at an airline has written a service that inspects prompts and answers yes or no. It only reads logs afterward, so it never stops a prompt, and staff reach Claude through three different apps.

Inference hooks put that service in the request path. They entered beta on August 5, 2026, for Claude Enterprise organizations. The organization points Claude at its AI security server, and each governed prompt across claude.ai, Cowork, and Claude Code is held until the server returns an allow or deny verdict. Inference proceeds only after that step.

Requests to the server are signed, and failure handling is configurable, so the engineer decides how failures are treated. Every denial is recorded in the compliance Activity Feed.